Prompt injection classifiers are an extra layer of defense that Anthropic adds to the computer use tool. They automatically scan what the tool returns, screenshots for example, looking for potential prompt injections, meaning commands embedded in content. On identifying one, the classifiers steer Claude to check whether the instruction truly came from you before it acts on that instruction.